An assistant forty turns into a cached conversation gets a refusal, and the application moves the request to another Claude model. The first model's prompt cache is no help, since every model keeps a separate one. The retry therefore writes the history to the new model's cache, at write prices that exceed read prices. A lengthy cached system prompt has the same problem. Applications in this position are the intended users of fallback credit, the Messages API beta (`fallback-credit-2026-07-01`) whose token gets the previously read portion billed as a cache read.